After clauses have been flagged and redlined, a contract review steps back to the whole deal: how risky the agreement is overall, which 3 issues matter most, what to lead with and concede in negotiation, and whether any urgency changes the approach. Claude is told to address those four topics in the Business Impact Summary, which is Step 7 of `/review-contract`, a skill in the Legal plugin of Anthropic's knowledge-work-plugins repository.